**A rule that admits more apps than its author intended**

This `match` block, from a Workload Identity Federation rule for Okta, accepts every service app on the Okta authorization server:

```json
"match": {
  "audience": "https://api.anthropic.com"
}
```

Those apps share one issuer, so pointing the rule at the right issuer singles out none of them. Whichever team can register a service app there could get a federated Anthropic token for the Claude API. The omitted field that causes this exposure is `subject_prefix`.